Among the models supported by token counting, the Claude API feature reached through `messages/count_tokens`, are members of the Fable, Mythos and Haiku families. Fable is represented by `claude-fable-5-2`, `claude-fable-5-1` and `claude-fable-5`. Mythos is represented by `claude-mythos-5-2`, `claude-mythos-5-1`, `claude-mythos-5` and `claude-mythos-preview`. Haiku is represented by `claude-haiku-5-5` and `claude-haiku-4-5-20251001`. For each, the feature estimates a message's input tokens before the message is sent.